**Dead air at the start of a stream: a bug?**

*Since we enabled thinking, our streamed Claude API responses begin with a pause. I assumed streaming guarantees instant output, so I'm blaming our proxy.*

Look at thinking before you blame the network. Streaming does not guarantee immediate visible output: when a Claude model thinks before it answers, a streamed response can open with seconds of nothing. What streams during that phase is decided by the `display` field on the thinking configuration. It can stream nothing readable, a readable summary, or the short progress notes that some models write between tool calls. Check which values and which default apply to the model you run. If you change the field, track time to first text and time to finish too, because a display setting can delay the answer.